**I'm putting together the access request for our Ping-to-Claude SSO project and want to get the permissions right the first time. Which roles are involved?**

Single sign-on (SSO) setup between Ping Identity and Claude takes admin rights in both systems. In Claude, the required role depends on the organization type. On a Team plan or Enterprise plan, it is Owner or Primary Owner. In a Console organization, it is Admin. In Ping, you need PingOne Environment Admin access or PingFederate Admin access, matching the product you use. For example, a company on a Claude Team plan with PingOne needs the Owner or Primary Owner role in Claude plus Environment Admin access in PingOne.